The source files compile, yet the last step of Hannah's build fails with missing symbols. She maintains a Linux kiosk program for a museum that lets visitors join live video tours, and she suspects the final program is not connected to every library it uses.

The Zoom plugin's SDK wrappers guide, kept in Anthropic's knowledge-work-plugins repository, shows the link step for its GTK sample on the Zoom Video SDK. The sample executable is called `SkeletonDemo`, and it is linked against four things:

```cmake
target_link_libraries(SkeletonDemo
    ${GTKMM_LIBRARIES}
    ${SDL2_LIBRARIES}
    ${ALSA_LIBRARIES}
    ${CMAKE_SOURCE_DIR}/lib/libvideosdk.so
)
```

The first three variables correspond to the GTKmm, SDL2 and ALSA modules that the guide locates with `pkg_check_modules`. The fourth entry is different: it is a direct path to the native Zoom Video SDK library, `libvideosdk.so`, in the `lib` folder under the CMake source directory. Hannah can compare her own list with these four entries.